The setup phase of the REST API + Webhooks pattern, as described in the partner-built Zoom plugin for Claude, is done once in the Zoom Marketplace portal. It consists of configuring Event Subscriptions: you subscribe to events such as `meeting.started` and `meeting.ended`, provide a webhook endpoint URL, and get the webhook secret token. The runtime phase of the pattern follows this one-time step.